Two sister companies, a brewery and a bottling plant, share an internal developer and a dashboard template. Both use Claude Enterprise, but the brewery is on a usage-based plan and the plant is on a seat-based one. The activity panels make sense for both, yet the spending panels look hard to compare.

Plan type explains it. In the Claude Enterprise Analytics API, engagement and adoption data is available on all Enterprise plans, so those panels need no changes. The cost and usage endpoints, which report per-user and organization-level token usage and cost over time, apply to usage-based Enterprise plans. For seat-based Enterprise plans they reflect usage credits only.

The developer should label the plant's panel as usage credits, not total spending. These cost and usage endpoints are also legacy, though still supported, and new integrations should use the Usage and Cost Analytics API.